A small company sells warehouse-inventory software that customers deploy in their own clouds. Some customers run on AWS, some on Google Cloud, and others buy through Microsoft. The lead developer wants to add a feature that has Claude explain stock discrepancies, and he needs to know where he can send prompts and get replies.

The Messages API, which gives direct prompting access to Claude models, is offered on seven platforms:

- Claude API
- Amazon Bedrock
- Amazon Bedrock (bedrock-runtime)
- Claude Platform on AWS
- Claude Models on Google Cloud (Anthropic managed)
- Claude Models on Google Cloud (Google managed)
- Microsoft Foundry

On all seven, its status is "Available" for all models, and it is stable. He can therefore design the discrepancy feature around the Messages API and match each customer to a platform from this list.